**Q: Zoom Video SDK frames to the UI thread: WinForms way vs. WPF way?**

The Zoom plugin's UI Integration Guide for Zoom Video SDK Windows, in Anthropic's knowledge-work-plugins repository, pairs a check with a dispatch call in each framework. WinForms uses `InvokeRequired` plus `BeginInvoke`:

```csharp
if (InvokeRequired) {
    BeginInvoke(new Action(() => OnPreviewVideo(sender, e)));
    return;
}
```

WPF uses `Dispatcher.CheckAccess()` plus `Dispatcher.BeginInvoke`:

```csharp
if (!Dispatcher.CheckAccess()) {
    Dispatcher.BeginInvoke(new Action<object, VideoFrameEventArgs>(OnPreviewVideoReceived), sender, e);
    return;
}
```

Each snippet opens a video frame event handler, which re-invokes itself on the UI thread and returns. The conditions read in opposite senses: the WinForms handler marshals when `InvokeRequired` is true, while the WPF handler marshals when `CheckAccess()` is false.